**We have self-hosted Claude Managed Agents sessions on Kubernetes that were last touched two months ago. What happens to them when I apply `dispatcher.retentionDays: 30`?**

Their `/workspace` volumes can start being deleted within about 5 minutes. The dispatcher counts the days that a sandbox was stopped before you set the value, so those sessions are already past a 30-day limit.

```yaml
dispatcher:
  retentionDays: 30
```

Deletion isn't guaranteed on that schedule, though, because the dispatcher can keep a volume longer than the number you set. If a particular session's files must go, archive that session after its turn ends. The dispatcher then usually deletes its volume within about 5 minutes.